**Risk register: "inspect all connections" on a Claude Enterprise MCP tunnel**

This register covers an MCP tunnel stack whose HTTP forward proxy intercepts TLS on every connection to Anthropic, from the setup component and from the tunnel client. The option is meant only for a proxy that you trust with both tunnel tokens, the setup token and the connect token.

**Risk 1: changes to the tunnel's certificate authorities.**
The proxy can read the setup token, whose holder can add or revoke a certificate authority (CA) on the tunnel. Switching to the other option, exempting the tunnel client, doesn't remove this risk, because every TLS-intercepting proxy can read a setup token.

**Risk 2: impersonation of the stack's proxy.**
Full inspection also reveals the connect token and your tunnel hostnames. With both tokens, a holder can pose as `mcp-proxy`, the proxy that is part of the stack and distinct from the network's forward proxy.
*Control:* revoke the setup token after setup.

**Risk 3: requests that the forward proxy originates.**
Once the tunnel client's image trusts the forward proxy's CA, the proxy can send its own requests to your MCP servers.
*Control:* require OAuth on each MCP server.

**Dependency: proxy configuration.**
This option needs WebSocket settings on the forward proxy.

**Assessed and not a risk: reading MCP traffic.**
Inspection doesn't expose MCP requests or responses. A second TLS session, between Anthropic and `mcp-proxy`, carries them inside the connection that the forward proxy inspects. Risk 3 still stands, because being unable to read existing requests doesn't stop the proxy from sending new ones.